Two Fable models (Claude Fable 5.2 and 5.1), two Mythos models (Claude Mythos 5.2 and 5.1), three Opus models (Claude Opus 5.6, 5.5 and 5), two Sonnet models (Claude Sonnet 5.6 and 5.5) and Claude Haiku 5.5 can all switch effort level during a conversation when a `system` message carries `output_config.effort`. These ten make up the Claude API's list for per-message effort, a Messages API feature that is in beta.